**Q: We use Claude through the Google Cloud integration in Anthropic's Python SDK. Did the endpoints it calls change at some point in October 2026?**

Yes. In version 1.16.0 of the Anthropic Python SDK, released on 2026-10-20, the Google Cloud integration switched to the v1 endpoints. The same change added the organization endpoint. This happened in the 1.x line, one day before version 2.0.0 shipped on 2026-10-21, so it is separate from the major-version release. If you are comparing behavior across installs, 1.16.0 is the dividing line for the move to v1 endpoints on Google Cloud.